When several Google credentials are available at once, the TypeScript SDK for Claude Models on Google Cloud (Anthropic managed), `@anthropic-ai/google-cloud-sdk`, has to decide which one produces the bearer token. Application Default Credentials rank lowest. A google-auth-library object passed as `googleAuth` or `authClient` outranks them. The option that wins over both on the `AnthropicGoogleCloud` client is an explicit `bearerTokenProvider`.